**Connecting Claude to banking data**

AI-powered access to account information, transactions and other insights requires a link between Claude and the user's banking data. One listing in the Claude marketplace on claude.com offers that link as an MCP server, a connector that Claude uses to reach the data. Its tagline reads "Query and analyze your financial data", and the name on the listing is Grasshopper Bank.